**CITATIONS.md and attribution in the nextflow-development skill**

CITATIONS.md is the file in each nf-core repository that holds the citations for that pipeline. The nextflow-development skill, part of the bio-research plugin in Anthropic's knowledge-work-plugins repository, points to it under Attribution and says to cite the appropriate pipeline when publishing results. Its example link is the file for rnaseq version 3.22.2: https://github.com/nf-core/rnaseq/blob/3.22.2/CITATIONS.md